A Claude Code cloud scheduled task, set up with `/schedule` in the CLI under a claude.ai login, runs on a timer, but a timer is not the only thing that can start it. Two further kinds of trigger can be added. A GitHub-event trigger is added by asking Claude for it. An API trigger is added at claude.ai/code/routines. Whatever starts the task, protect `main` with a GitHub branch rule the task can't bypass before leaving it running.